**A teammate's script has `claudeOrganization` in the URL where mine has `workspaces/...`. Which of us has it wrong?**

Possibly neither. Claude Models on Google Cloud (Anthropic managed) has two base URLs, and the route you call decides which one is right.

Most Claude API endpoints use the one that names a workspace:

```text
https://claude.googleapis.com/v1/projects/{project}/locations/global/workspaces/{workspace}/invoke
```

Three groups of routes use a URL with no workspace in it. They are the organization-level routes under `/v1/organizations/`, the user profile routes under `/v1/user_profiles`, and the routes under `/v1/compliance/`:

```text
https://claude.googleapis.com/v1/projects/{project}/locations/global/claudeOrganization/invoke
```

Compare the paths the two scripts append after `/invoke`. If your teammate calls one of those three groups and you call the Messages API, both URLs are correct.